**Q: I already signed in to Sentry inside Claude Code while setting up sentry-autofix. Surely the agent sessions can reuse that login?**

They can't. The sentry-autofix quickstart in anthropics/claude-quickstarts has you authorize Sentry twice, because two clients hold separate credentials. The first is Sentry's Agent Plugin for Claude Code, used during the setup conversation. If Claude reports the plugin's `sentry` server as unauthenticated, run `/mcp` inside Claude Code and sign in. Claude Code owns that OAuth session and doesn't share it. The second client is the Anthropic vault, which holds the credential for Claude Managed Agents sessions that a webhook starts. That one gets its own authorization when `./agents/setup.sh` runs `npm run sentry-login`.